Priya maintains her company's search service and wants Claude Desktop on third-party (3P), where the organization configures the inference provider, to use it. She put a placeholder for the search words into the address, and her logs show the placeholder arriving unchanged.

The built-in `websearch` server with `provider: "custom"` is the right feature, but it substitutes nothing into the URL. Claude Desktop sends every search as an HTTP `POST` to `customUrl` exactly as written, with `Content-Type: application/json`, any headers from `headers` and `headersHelper`, and the body `{"q": "<search terms>"}`. Priya removes the placeholder and reads `q` from the body.

```json
{
  "managedMcpServers": [
    {
      "name": "Web search",
      "server": "websearch",
      "provider": "custom",
      "customUrl": "https://search.internal.example.com/v1/search",
      "headersHelper": "/opt/org/bin/search-headers",
      "toolPolicy": { "web_search": "allow" }
    }
  ]
}
```

`headersHelper` is an executable that prints the auth header as flat JSON; this path is for macOS and Linux. Keys don't belong in `headers`.